"There's a safety filter, so it can only visit safe sites, right?" A product manager at a scholarship-finder startup asked this after learning that the agent's network had been left open.

The filter does less than she assumed. When a Claude Managed Agents (beta) cloud environment uses `unrestricted` networking, code in the sandbox can send requests to any host on the internet apart from those on a general safety blocklist. A blocklist names what is shut out, while an allowlist names what is let in, and this one is only the former. It places no limit on which remaining sites the agent contacts or on what the agent does once there.

If the startup can name its scholarship sites, `limited` networking with those hosts in `allowed_hosts` provides the explicit list she had in mind. `unrestricted` is for sites that cannot be listed in advance.